A party accused of taking a trade secret may say that it reverse engineered the information, or the secret may have been disclosed inadvertently. The first is a defense on the condition that lawful means were used, so its plausibility on the facts gets flagged. The second turns on whether the discloser was under a duty and whether the recipient knew, or had reason to know, that the duty was breached. Claude is instructed to handle both points this way by the ip-legal infringement-triage skill in Anthropic's claude-for-legal repository.